`client.messages.create` in the Python SDK sends a valid request to Claude Sonnet 5.6 with a model ID, `max_tokens`, a user message, and an effort level in `output_config`. The example omits `thinking`, so adaptive thinking applies. It prints `response.stop_reason`, then loops over `response.content` and prints `block.text` only for blocks whose type is `"text"`.

```python
client = anthropic.Anthropic()

response = client.messages.create(
    model="claude-sonnet-5-6",
    max_tokens=4096,
    messages=[{"role": "user", "content": "..."}],
    output_config={"effort": "medium"},
)

print(f"Stop reason: {response.stop_reason}")
for block in response.content:
    if block.type == "text":
        print(block.text)
```